You don't arrange the AWS Marketplace subscription yourself, and you don't search for a private offer from Anthropic either. AWS takes care of the subscription, while the AWS Console finds any such offer and asks you to accept it in AWS Marketplace. Your part is to agree to the AWS Customer Agreement, the AWS Privacy Notice, and Anthropic's End User License Agreement, click **Continue**, and remain on the page showing **Sign-up in progress** for a few minutes until you're redirected automatically. That is the sign-up phase of Claude Platform on AWS.